Zoom Cobrowse SDK credentials consist of an SDK Key and an SDK Secret, and they are obtained in Zoom Workplace. According to the Zoom plugin's Cobrowse SDK get-started guide, the developer goes to **Advanced** → **Zoom CPaaS** → **Manage**, clicks **Build App**, and then locates **SDK Key** and **SDK Secret**. Getting these credentials is the first step of the guide's integration for collaborative browsing on a website.